The identity token used by Claude Tag's Federated agent access is a JSON Web Token (JWT) that Anthropic signs and that stays valid for 10 minutes. Its audience names the destination the token is meant for. Its subject names your organization and the agent, in this form:

```
wimse://identity.anthropic.com/org/<your organization ID>/agent/<agent ID>
```